**Q: I've put the MCP Inspector behind a reverse proxy at `https://inspector.example.com` and the backend keeps answering 403. Which settings am I missing?**

Two headers matter here. The browser's `Origin` is now the public address, which doesn't match the host the Inspector is bound to, so allow it explicitly:

```
ALLOWED_ORIGINS=https://inspector.example.com
```

The second is `Host`. If your proxy rewrites it to a name that isn't in `ALLOWED_ORIGINS`, the backend answers `403` until you also allow that name:

```
MCP_INSPECTOR_ALLOWED_HOSTS=inspector.example.com
```

A value with a leading dot, `.example.com`, covers a domain together with its subdomains. `ALLOWED_ORIGINS` replaces the default list, so add any loopback origins you still browse from. MCP Apps additionally need `MCP_SANDBOX_FULL_ADDRESS` in this setup.